# How to add a Slack tool in a new category (agent-sdk-workshop, Python Agent SDK)

A new tool reaches an agent-sdk-workshop breakout in four steps: open the library, write the function, register it, and list its category in the breakout's configuration.

**1. Open the library.** The file is `02-breakouts/_shared/tool_library.py`. Start a new block for the new category.

**2. Write the tool.** It is an async function with the `@tool` decorator. `_text_result` is the workshop's helper for building the return value.

```python
@tool(
    "send_slack_message",
    "Send a message to a Slack channel. Use for notifications and alerts. "
    "Returns confirmation, does not wait for replies.",
    {"channel": str, "message": str},
)
async def send_slack_message(args: dict) -> dict:
    channel = args.get("channel", "")
    message = args.get("message", "")
    return _text_result(
        f"[MOCK] Would have posted to #{channel}:\n{message}"
    )
```

This version is a mock. Nothing is sent to Slack, and the tool only returns text that describes what it would have posted. A production version would call the Slack API in the function body.

**3. Register it.** A new category needs its own server and its own key in `TOOL_CATALOG`, the dict at the bottom of the file.

```python
notifications_server = create_sdk_mcp_server(
    name="notifications", version="1.0.0",
    tools=[send_slack_message],
)

TOOL_CATALOG = {
    ...
    "notifications": (
        notifications_server,
        ["mcp__notifications__send_slack_message"],
    ),
}
```

**4. Turn it on.** Open the `config.py` of the breakout that should use the tool and add the category to `TOOL_CATEGORIES`.

```python
TOOL_CATEGORIES = ["knowledge", "notifications"]
```

Run the breakout again, and the tool is live there.